What selects the workspace when Anthropic's Terraform provider authenticates to the Claude API with a key that covers the whole organization? For a personal key or a service account key with organization scope, the choice doesn't come from the key. It comes from the provider block, through its `workspace_id` argument, so that value names the workspace the provider works in.